Ordering is not guaranteed for Managed Agents webhooks, the notifications Anthropic POSTs when a resource changes state. Events do not necessarily arrive in the order in which they occurred. A `session.status_idled` event may land before `session.outcome_evaluation_ended`, and a `.deleted` event can land before the `.archived` event for the same resource. Application state should come from the resource you fetch after a notification, not from the sequence of arrivals.